# How to maintain a lean CLAUDE.md in Claude Code

`CLAUDE.md` is the project notes file that Claude Code places in front of every turn. Prompt caching lowers the bill for it, since each turn after the first reads the file at the much cheaper cache-read rate. The file nevertheless occupies part of the context window (the maximum text the model can consider at once) on every message, which is the reason to keep it short.

1. **Wait for the second correction.** Under the "two strikes" rule, a note is added only when you have had to correct Claude twice on the same thing. A problem that has appeared once is usually a one-off and does not need a permanent line.
2. **Write the note straight away.** Update the file right after the session in which the second correction happened. The fix is fresh at that point and takes about a minute to record.
3. **Check the length.** Aim for fewer than roughly 200 lines. If the file is already full, make room for the new note by taking an older one out.
4. **Reread the file every few weeks.** Go through all of it, not only the recent additions. Delete each entry that is no longer true, and each entry whose purpose you cannot remember.

Step 4 exists because an outdated note does more damage than an absent one. A missing note leaves a gap, whereas a stale note actively sends Claude in the wrong direction, and it does so in a file that accompanies every turn.